**From recurring research chores to three tools**

Explaining the same research to Claude again and again, keeping up with new papers, and judging whether a new model helps are three recurring chores for a scientist. A workspace that already holds the research context answers the first, an agent that delivers a weekly report on new papers handles the second, and a benchmark of five tasks settles the third. Learners build all three in AI Fluency for Scientists (beta) on Claude Academy.